**Q: Does the Keel plugin have tools for its strategy library, or for things like monitoring and sharing?**

It does. For the Keel library, the plugin lists `keel_library_list`, `keel_library_get` and `keel_library_fork`, and Keel says you can start from a verified strategy in that library. Alongside them are `keel_live_monitor`, `keel_share_create` and `keel_open_in_app`. Keel, which builds and backtests strategies for Hyperliquid crypto perpetual futures (perps), describes matching capabilities for Claude users: seeing how the strategies you run in Keel are doing, and sharing a result by link. Nothing becomes public unless you share it, and starting or stopping a strategy is something you do in the Keel web app, since Claude cannot run one with real capital.